Someone who wants Claude to have skills for Power BI work can find a plugin for that purpose in the Claude marketplace. The areas it claims to cover run from semantic models, DAX and Power Query through refresh, security and report design to performance, governance and marketing analytics. These come packaged as Agent Skills, and the marketplace entry is titled Power BI Skills - Automations.app.